Back from lunch, Hana can't recall whether her terminal is pointed at the sandbox or at the workspace for pub-trivia hosts who buy her quiz generator. Firing a test request to find out won't help. Her company offers Enterprise Frontier Safeguards (EFS) to those hosts, and a Messages API request through the wrong workspace can succeed without EFS.

With CLI sign-in on Claude Platform, the active CLI profile decides the workspace. Hana signs in under a profile for the workspace she wants, activates that profile, and then confirms the result:

```bash
ant profile activate <profile>
ant auth status
```

The first command activates the profile signed in for that workspace, with `<profile>` replaced by its name. The second is the confirmation step, which she runs before sending Messages API requests that should go through the EFS workspace.